**MCP connector: three platforms, all in beta**

The MCP connector is one of Claude's agentic and orchestration features. It is available as a beta on the first-party Claude API, on Claude Platform on AWS (operated by Anthropic) and on Microsoft Foundry. It is not supported on Amazon Bedrock or Google Cloud Vertex AI, so code for those providers needs the first-party Claude API or a different approach.